**How to hold a tool call for a human answer, following Blast Radius**

Blast Radius is an example Claude Code mod (a plugin with hooks and its own UI) that makes a risky Bash call wait for Proceed or Cancel. These steps follow its design.

**Step 1: Hold the `tool.call` without spending the hook's budget.** The Blast Radius README states that a hook has a 10-second budget for its own code, far too short to wait for a person, and that time spent inside a `$` call doesn't count. The hold is therefore a loop that waits on this call until a button's `onPress` sets the decision:

```js
$.process.run(["sleep", "0.25"])
```

**Step 2: Measure safely.** Run the measuring commands with `$.process.run` and pass paths as arguments, so that nothing in a path runs as shell.

**Step 3: Pick a place to draw.** Claude Code does not place a pane in a narrow terminal. Blast Radius checks `isPlaced` and, when the `Pane` has not been placed, draws the same report in the `AbovePrompt` band, the strip above the prompt.

**Step 4: Make refusal the default.** Cancel has the focus when the pane opens, so pressing Enter refuses the command rather than running it. An error during the hold refuses the command too.

**Step 5: Queue overlapping holds.** Blast Radius puts them in a queue, and the buttons always answer the command that is shown.

**Step 6: Explain the refusal.** Return `{ deny }` with a reason that Claude can act on.